**Q: I need to rename one of our organization's webhook endpoints through the Claude API. Do I have to send the whole object back, like a PUT?**

No. The Update Organization Webhook Endpoint operation is a POST to `/v1/organizations/webhooks/{webhook_endpoint_id}`, and it performs a partial update. The fields in your request body are changed and every other field keeps its value. For a rename, the body needs nothing but `name`:

```bash
curl https://api.anthropic.com/v1/organizations/webhooks/$WEBHOOK_ENDPOINT_ID \
    -H 'Content-Type: application/json' \
    -H 'anthropic-version: 2026-10-21' \
    -H 'anthropic-beta: webhooks-2026-10-07' \
    -H "Authorization: Bearer $ANTHROPIC_API_KEY" \
    -d '{"name": "ops-alerts"}'
```

This API is in beta, so the `anthropic-beta: webhooks-2026-10-07` header is required. Anthropic must also have turned organization webhook endpoints on for your organization, and they are not offered to organizations with HIPAA readiness enabled.